Skills in Claude Cowork, the reusable playbooks that teach Claude a specific kind of work, are used automatically at the point in a task where they are needed. Claude notices that the task matches a skill the user has installed and loads that skill without being asked. Naming the skill is not required, but it is allowed: a user who wants to be explicit can say something like "use the board memo drafting skill."